`eager_input_streaming` is the field associated with fine-grained tool streaming. Claude Models on Google Cloud (Anthropic managed), the Google Cloud platform run by Anthropic and separate from Vertex AI, lists fine-grained tool streaming as supported and generally available. The field comes with one caution on this platform: should a request that includes `eager_input_streaming` return a 400, leave the field off.